Each agent inside a workflow run consumes tokens, so sending a small job through a run spends tokens that the job may not need. In Claude Managed Agents (beta), where a run is the background execution of a multi-agent program that the agent wrote, you draw the line in words. For contract review, "more than a few contracts" can call for a run that reads in parallel and combines findings, while one or two contracts are handled by the agent alone. That guidance goes in the system prompt of an agent with dynamic workflows on (`multiagent_20261001` type, not offered on Amazon Bedrock).